Managed policy settings are an admin control for Claude business plans that Anthropic announced on August 20, 2025. With them, admins deploy and enforce settings across all users of Claude Code, Anthropic's coding agent, so that the settings match the organization's internal policies. The settings covered include tool permissions, file access restrictions and MCP server configurations.